**Vector databases and K nearest embeddings**

Vector databases are what the Claude Cookbooks guide to Voyage AI embeddings points to for nearest neighbor search at scale. When the goal is to find the K nearest embedding vectors over a large corpus, meaning the K stored text vectors closest to a given vector, the guide recommends using the capabilities built into most vector databases. The recommendation is tied to corpus size; it appears in the guide's answer on calculating distance between embeddings and names no particular database.